Prep time per call and rep-reported confidence are the measures for a Sales team using Claude Cowork for pre-call research and brief generation. Time from close to narrative and analyst hours per cycle track Finance's variance analysis with root-cause commentary. Review turnaround time and queue depth show how Legal is doing with reviewing and redlining NDAs (non-disclosure agreements) against its playbook. These first use cases and metrics are Anthropic's suggestions in "Deploying Claude across your organization."